Capabilities that reach things on a user's computer need software open on that computer, and for Claude Cowork that software is the Claude Desktop app. A session steered from web or mobile relies on it for local file access, browser use, computer use, and local connectors, which includes plugins that contain local MCP servers. Running the session in the cloud does not lift this requirement, and desktop remains the full Cowork experience.